`BetaAbstractComputerToolset20260801` is the class to subclass for the computer toolset in the Anthropic Python SDK, and it has an async twin that can be subclassed instead. A subclass lets Claude drive a desktop. The computer toolset has its own options and result types, involves coordinate scaling, is subject to an image-size limit, and has guidance on running it safely. If the toolset raises a `ToolError`, which is the SDK's exception for reporting a tool error to the model, only the text blocks of that error are sent.